**Organization-level reasons that no flagged message can be read**

An organization may have lost Anthropic's approval to turn off Anthropic Human Review, or Anthropic may not have enabled message reads for it. Either can explain why all Safety Cases API requests to read flagged messages return 404. Both are topics to raise with your Anthropic account team. Before doing so, compare your requests with the limits on message reads and retry at a later time to see whether the failures persist.